A market research tool streams answers from Claude Sonnet 5.6 and has a side panel for summaries of Claude's thinking. On hard questions the panel sits blank for a long stretch, then fills in late. The developer starts hunting for a request option that makes the text arrive sooner.

No request setting changes this. On Claude Sonnet 5.6 and Claude Opus 5.6, each thinking summary arrives after the reasoning ends, so the client should keep the stream open and wait.

The Claude API offers two other ways to fill the gap, both in beta. To show progress while Claude thinks, the tool can stream an estimated token count. To show what Claude is working on, it can request thinking titles in place of summaries by setting `display` to `"titles"` in `thinking`. Titles come only on streaming requests, and some blocks have none.